Matter workspaces, as used by the infringement-triage skill in Anthropic's ip-legal plugin (claude-for-legal), are disabled by default for in-house users. When they are enabled and no matter is active, Claude is told to ask which matter applies; the user runs `/ip-legal:matter-workspace switch <slug>` or says `practice-level`. Claude then loads the active matter's `matter.md` and writes outputs to:

```
~/.claude/plugins/config/claude-for-legal/ip-legal/matters/<matter-slug>/
```

It is never to read another matter's files unless `Cross-matter context` is `on`.